**A working curl command for setting a marketplace default**

*Could someone paste a complete curl example? I just want our org's plugin marketplace to default to "available" and I keep second-guessing the headers.*

This request to the Plugins API's Update Plugin Marketplace endpoint does it:

```bash
curl https://api.anthropic.com/v1/organizations/plugin_marketplaces/$MARKETPLACE_ID \
    -H 'Content-Type: application/json' \
    -H 'anthropic-version: 2026-10-21' \
    -H "Authorization: Bearer $ANTHROPIC_API_KEY" \
    -d '{
          "default_installation_preference": "available"
        }'
```

Set `$MARKETPLACE_ID` to your marketplace's ID (it starts with `marketplace_`) and `$ANTHROPIC_API_KEY` to an Admin API key with the `write:plugins` scope. Your organization must be a Claude Enterprise one without HIPAA readiness enabled, and the marketplace must be the organization's own. Before running it, know that the default can be changed afterward but not removed.